Strict tool use has a per-request cap on Claude Opus 5.6 and Claude Sonnet 5.6: a single Claude API request can have up to 256 strict tools. A strict tool is one that sets `strict: true`, which holds the inputs Claude generates for it to the tool's schema. Strict tool use is one of the two structured outputs features, the other being JSON outputs through `output_config.format`.